**`CLAUDE_CLIENT_PRESENCE_FILE` in Claude Code**

`CLAUDE_CLIENT_PRESENCE_FILE` is an environment variable that Claude Code 2.1.181 added on June 17, 2026. It is pointed at a marker file. With the variable aimed at that file, mobile push notifications are suppressed while the user is at the machine, so the phone does not get alerts during that time.